**`anthropic_rbac_group` data source: required argument**

`anthropic_rbac_group` is a data source in the Anthropic Terraform provider, meaning that it reads an existing object, in this case an RBAC (role-based access control) Group. Its schema has a single required argument, a string that carries the ID of the RBAC Group to read:

```
rbac_group_id (String)
```

The provider is installed from the Terraform Registry under the address `anthropics/anthropic`. It is in public beta, so breaking changes that require configuration updates may occur as development continues.